An engineer at a recruiting firm, Daniel, is building a tool that takes in the transcript and the chat from interview calls. He is unsure whether each kind of data needs its own link to Zoom or whether everything should share one. The Zoom plugin's RTMS connection reference, in Anthropic's knowledge-work-plugins repository, describes two modes. In Split mode, the app opens one connection per media type, and the reference calls it best for most use cases. It explains that the RTMS media server supports multiple connections with different media types. For Daniel, that means one media connection for transcript and another for chat. The other option, Unified mode, puts all media on one connection and is meant for audio and video that must stay in sync.